Show notes for a podcast network come from a tool in which Claude reads episode transcripts. Usually Claude opens them together, but now and then it goes one by one. The developer is sketching a scheduler of his own to force the batching.

A prompt is enough. Claude's latest models already have a high success rate at parallel tool calling, and an instruction can raise it to about 100 percent:

```text
<use_parallel_tool_calls>
If you intend to call multiple tools and there are no dependencies between the tool
calls, make all of the independent tool calls in parallel. For example, when reading
3 files, run 3 tool calls in parallel to read all 3 files into context at the same
time. However, if some tool calls depend on previous calls to inform dependent values
like the parameters, do NOT call these tools in parallel and instead call them
sequentially. Never use placeholders or guess missing parameters in tool calls.
</use_parallel_tool_calls>
```

The second half matters for his tool. A guest lookup that needs a name from a transcript has to wait for that transcript instead of running with a guessed name.